A security engineer at a manufacturer on a Claude Enterprise plan was asked to sign off on a sentence: "Work accounts cannot be used from phones." The company had selected Block all mobile apps, and he wanted to know whether a determined employee could get around it.

The sentence overstates what the Mobile app restriction setting does. Available on Team and Enterprise plans, it is a policy control for official Claude apps and mobile browsers. It isn't designed to stop a modified app, a custom client, or a browser that hides what it is.

For stronger controls, the setting should be used together with SSO (single sign-on), IP allowlisting, and device management. IP allowlisting is in public beta and is offered on Enterprise plans, so his company is eligible. He can keep the block in place, add those controls, and reword the sentence to describe a policy for official apps and detectable mobile browsers.